**Q: I've only used AI chat tools for quick lookups. What is Claude actually meant for?**

Claude Academy, Anthropic's learning site, describes Claude as "your thinking partner for big ambitions." The emphasis is on conversation: you and Claude go back and forth on something substantial.

Three kinds of work come with that description. You can work through a problem with Claude, you can pressure-test a draft, and you can make sense of a dataset. If you have a proposal you suspect has weak spots, or a table of numbers you can't yet interpret, bring it into a conversation with Claude and reason about it together.